**`state: "enabled"`**

`"enabled"` is the `state` value that resumes deliveries to a Claude API organization webhook endpoint. It also clears `disabled_reason`, a field of the endpoint object. Events from the period when the endpoint was disabled are never delivered.

```json
{"state": "enabled"}
```

Send it to `POST /v1/organizations/webhooks/{webhook_endpoint_id}` with `anthropic-beta: webhooks-2026-10-07`. The feature is in beta and returns `404` until Anthropic turns it on for the organization. Organizations with HIPAA readiness enabled cannot use it.